After a merger, a publishing house decides that everyone will move to the login system used by the company that acquired it. Mei, the systems engineer in charge of the move, lists every tool tied to the old system, and the team's Claude sign-in is on that list. She is not starting from nothing; she has a working connection that must now point somewhere else.

The login system in question is called an Identity Provider, or IdP, and changing it has its own article in the Claude Help Center: "Switch to a different Identity Provider (IdP)". It is a separate article from "Set up single sign-on (SSO)", and its title matches Mei's case of replacing one provider with another. Both belong to the collection "Identity management (SSO, JIT, SCIM)". That collection also contains a sub-collection, "Setup by identity provider", with 5 articles organized by provider.